A spreadsheet add-in explains formulas and drafts financial commentary. Its instructions, reply length cap and request settings were all tuned on Claude Opus 5. The developer has updated the model ID to `claude-opus-5-6` and cleared the request errors, and now wonders what tuning remains.

Three reviews apply to any migration to Claude Opus 5.6, whatever the starting model. Test several effort levels, revisit the output token limit, and review the prompts.

The first two carry extra weight for this add-in. Compared with Claude Opus 5, Claude Opus 5.6 has a lower default effort, so the effort level should be set explicitly after comparing a few. Thinking also can't be disabled on Claude Opus 5.6, and its tokens need a place in the budget. For the third review, Anthropic publishes a page titled "Prompting Claude Opus 5.6" on what to change in prompts.